`truegradient-forecast-risk` is a ranking skill in the TrueGradient Planning Analysis plugin for Claude. It orders products, SKUs, variants, categories, brands, channels or regions by which carry the most forecast risk in TrueGradient. To do so, it combines stored data for accuracy, bias, volume contribution and `trust_zone`.